To send Claude down different paths for new and existing content, a skill can open with a step that determines the modification type. The question "Creating new content?" leads to a "Creation workflow", and "Editing existing content?" leads to an "Editing workflow". Each branch then gets its own numbered item further down:

```markdown
2. Creation workflow: [steps]
3. Editing workflow: [steps]
```

This layout is the example of a conditional workflow, the pattern for tasks with branching logic, shown in `workflows.md`, the skill-creator skill's workflow patterns reference in Anthropic's anthropics/financial-services repository.